# Two ways to get a Zoom transcript: webhook file or REST call

The Recording & Transcription guide in the partner-built Zoom plugin (Anthropic's knowledge-work-plugins repository) shows two code routes to a meeting transcript.

| | Webhook route | REST route |
|---|---|---|
| Starting point | The `recording.completed` webhook | A meeting UUID |
| File | The VTT (WebVTT caption) file, which the guide says comes with the webhook | The entry in `recording_files` whose `file_type` is `TRANSCRIPT` |
| Lookup call | None | `GET https://api.zoom.us/v2/meetings/{meetingUuid}/recordings` with a Bearer token |

**Webhook route.** The downloaded text goes to `parseVTT`, the guide's simple parser. It splits the content into lines, opens a cue with `start` and `end` times at each line containing `-->`, appends the following non-empty lines to the cue's text, and closes the cue at a blank line.

**REST route.** The guide presents this as the alternative. The meeting UUID goes into the URL path, and the guide notes that it must be double-encoded if it contains `/` or `//`.

**What they share.** Both routes end in the same download function. Because `download_url` requires authentication, that function sends an `Authorization` header with a Bearer token.

```javascript
async function downloadTranscript(file, meetingUuid) {
  const response = await axios.get(file.download_url, {
    headers: { 'Authorization': `Bearer ${accessToken}` }
  });

  const vttContent = response.data;
  const parsed = parseVTT(vttContent);

  return parsed;
}

async function getTranscriptFromAPI(meetingUuid) {
  const encodedUuid = encodeURIComponent(encodeURIComponent(meetingUuid));

  const response = await axios.get(
    `https://api.zoom.us/v2/meetings/${encodedUuid}/recordings`,
    { headers: { 'Authorization': `Bearer ${accessToken}` } }
  );

  const transcriptFile = response.data.recording_files.find(
    f => f.file_type === 'TRANSCRIPT'
  );

  if (transcriptFile) {
    return await downloadTranscript(transcriptFile, meetingUuid);
  }
}
```